**Q: I'm defining types for the skill analytics response. Does it have anything about price or spend, and can I model those as numbers like the counts?**

Each row from the Claude API's Get Skill Usage endpoint (`GET /v1/organizations/analytics/skills`) includes three such fields: `attributed_list_price`, `estimated_overage_spend` and `currency`. Don't type them the way you type the counts. In the example response all three are strings, whereas `invocation_count` is a number. Here is an excerpt with placeholder values:

```json
{
  "attributed_list_price": "attributed_list_price",
  "estimated_overage_spend": "estimated_overage_spend",
  "currency": "currency",
  "invocation_count": 0
}
```

The three fields are at the top level of each row in the `data` array. To call the endpoint, your organization needs a Claude Enterprise plan and an API key with the `read:analytics` scope.